**Recovering from Claude Code's cloud environments service error**

The error stating that the cloud environments service returned an empty response, or a response in an unexpected format, is usually temporary. Its text ends with `This is usually temporary — try again in a moment.` Retry the action that triggered it, such as `/remote-env`, because Claude Code requests the environments list again each time. If the message keeps appearing, check status.claude.com for active incidents.